**Sending retrieved passages together with a question, image or document**

A RAG (Retrieval-Augmented Generation) application often needs to send retrieved passages in the same turn as the user's question, and sometimes with an image or a document too. The Claude Messages API accepts all of these in one user message. Each retrieved passage goes in a `search_result` content block, and those blocks may sit next to `text`, image, document or any other content blocks at the top level of the message. Claude Managed Agents differs: it takes `search_result` blocks only in tool results, not in `user.message` events.